**Why the session stays active while you decide**

Other scripts keep running, sibling calls in the same script can go ahead, and the agent can continue its work, all while you consider a single request. The server may delay a given call, but the pending request itself stops none of that activity. This is the single-call scope of an approval under async tools, the script-based way of calling tools in the Claude Managed Agents beta (`managed-agents-2026-04-01`).